**Agent Skill scope: too narrow and too broad**

The scope of an Agent Skill can miss in two directions. Skills scoped too narrowly force multiple skills to load for a single task, which risks overhead and conflicting instructions. Skills scoped too broadly have a different problem: they become hard to activate precisely. Both outcomes come from the author's choice about how much work one skill covers.